Priya hosts a weekly gardening show and records both video and audio. She already works in Claude and wonders whether she can hand it her editing without learning a separate timeline tool first. While browsing the Claude marketplace she finds Descript, listed as a plugin at claude.com/marketplace/plugins/descript-descriptinc.

The listing describes Descript as a video and podcast editor that the user directs from Claude. In other words, the editor is Descript, and the person gives it instructions from within Claude. That matches Priya's situation, since her show is both a video and a podcast. To start, she opens the listing and chooses "Add to Claude", a link that opens in a new tab.